**Why two `instanceof` tests in every PHP streaming loop?**

*A reviewer who likes tidy code:* Streaming loops for the Anthropic PHP SDK seem to check types twice before printing. Isn't one of those redundant?

*Answer:* They test different objects. The first asks whether the event is a `RawContentBlockDeltaEvent`. The second asks whether that event's `delta` property is a `TextDelta`. A delta can be another type, such as `InputJSONDelta` for tool input, so keep both before reading `text`:

```php
if ($event instanceof RawContentBlockDeltaEvent && $event->delta instanceof TextDelta) {
    echo $event->delta->text;
}
```

Those two classes come from `Anthropic\Messages` and fit streams from `$client->messages`. When the stream comes from `->beta->messages`, write the same pair of checks against the `Beta`-prefixed classes in `Anthropic\Beta\Messages`.